Accuracy and objectivity in an equity research initiation report depend, in Anthropic's template, on a few habits: citing a source for every data point, proofreading with particular attention to financial data and calculations, and presenting both positive and negative aspects objectively. Writers are also told to prefer specific data and examples over generic statements, a rule labeled "Specific > Generic". These points appear among the usage notes of `report-template.md`, the initiating-coverage skill's template in the anthropics/financial-services repository.